Who picks the moment to call a function, and who actually runs it, when an application uses the Claude API? Claude picks the moment, guided by the user's request and by the description attached to the tool. Running is a separate job: Claude emits a structured call, which goes either to the developer's application or to Anthropic for execution. Tools of the first sort are called client tools, those of the second sort server tools, and the overall feature is tool use.